Halfway through a long tabletop campaign, a game-master bot on `claude-opus-5-5` rewrote an early scene in its history. The next failure came from an unexpected place: the step that checks how big the conversation is, which the developer assumed never inspected Claude's earlier reasoning.

It does. On the Claude API, token counting applies the prefix check, which verifies that the content before a thinking block matches what was there when Claude produced it. A mismatch can return the same 400 error a Messages request gets: "The block is bound to a different conversation".

The counting request accepts the same remedy. Send the beta header `anthropic-beta: thinking-binding-controls-2026-08-01` and include:

```json
{
  "thinking": {
    "type": "adaptive",
    "block_binding": {
      "prefix_mismatch_behavior": "drop_block"
    }
  }
}
```

That stops the error. The lasting fix is to stop rewriting earlier turns and keep the history append-only.